A hardware program manager is building a case for faster chip testing and needs a published number from a company that has tried AI for the job, along with the setup behind that number.

The UST case study on claude.com reported that UST, a global digital transformation company, cut chip validation cycle time by 50–70%. The setup was UST's hardware validation platform, where Claude Code runs Opus 4.8. There, Claude Code reads chip schematics directly, then generates and runs regression tests to check downstream effects. Claude also compares live equipment data against a digital twin, a virtual replica of the hardware, to flag signal-integrity issues before production.

When quoting the figure, the manager should give it as a range and attribute it to UST's own platform. The case study adds that UST's goal is to make its pipeline even faster.